A game studio already has a workspace for its localization pipeline and would rather reuse it than create another when adding safeguards. The developer also figures the region is a detail to tidy up later.

On Claude Platform on AWS, Enterprise Frontier Safeguards (EFS, in beta) should go on a new workspace, even for an organization that has workspaces already. The region needs deciding at creation, because the workspace's **AWS region** can't be changed afterward.

Anthropic recommends `us-east-2` for that setting to avoid network transfer costs. It is a recommendation and not a requirement, so the studio may pick another region. This value is easy to confuse with the one for the Amazon S3 bucket, where the recommendation is `us-east-1`. The two are separate settings: `us-east-2` is for the workspace and `us-east-1` is for the bucket.